**My test suite for our planned Claude support chatbot only has happy-path questions, and I suspect I'm missing whole categories. How can I see the gaps?**

Take your ideal customer interaction and split it into every individual task Claude should be able to perform. According to Anthropic's customer support agent guide, that breakdown gives you a good sense of the range of interactions your test cases have to account for. For a car insurance bot, the list includes redirecting off-topic questions, adapting quote questions to customer responses and answering follow-ups about a quote.

If a list feels too flat, draw it. Some teams find it helpful to visualize the interaction as a flowchart of possible conversation inflection points, the places where the chat changes direction depending on what the user requests.